**Decision guide: will a connector tool run without a prompt in Claude Enterprise?**

Use these questions for a member on a Claude Enterprise plan whose role is "Custom." Connector permissions are enforced on Anthropic's servers and cover Claude on web and desktop, Claude Mobile (iOS and Android), Claude Cowork (cloud and desktop) and Claude Code, but two of these products add checks of their own.

**1. What do the four standard layers allow?** Access is resolved in sequence: the grant on each role ("Always allow," "Always ask," or "Blocked"), the combination across all of the member's roles, the organization-wide tool policy, and finally the member's personal setting. In chat on web or desktop, skipping confirmation requires an effective ceiling of "Always allow" and a personal choice of "Always allow."

**2. Is the member working in Claude Cowork with a write-capable tool?** Check the organization setting named Allow "Always allow" for connector tools. It is off by default, and no custom role grant overrides it. While it is off, "Allow for all tasks" is grayed out and members approve write tools task by task, even if the policy and every role say "Always allow."

**3. Is the member using Claude Code?** Managed Settings policies and connector permissions combine so that the most restrictive applies, and a tool runs without a prompt only when both permit it. Blocked tools are rejected and appear as disabled.

**4. Is it a Claude Code session in Claude Desktop running locally or over SSH?** There, a role's "Always ask" adds no confirmation. Unless the organization-wide policy is also "Always ask," Claude Code's own permission mode and saved rules decide, and the tool may run without asking.